AWS Core is a plugin listed in the Claude plugin marketplace, at claude.com/marketplace/plugins/aws-core. Its stated scope is to "build, deploy, and operate applications on AWS." The plugin delivers this through skills grouped around three kinds of work: authoring infrastructure-as-code, using core AWS services, and completing common tasks. Infrastructure-as-code here means describing cloud resources in files rather than setting them up by hand.